**Q: What kinds of events can a Windows app built on the Zoom Video SDK listen for, and what are the callbacks called?**

Events arrive as callbacks on `IZoomVideoSDKDelegate`, the class your app subclasses. The Zoom plugin's "SDK Architecture Pattern" guide (anthropics/knowledge-work-plugins) shows these among the 80+ methods:

- Session lifecycle: `onSessionJoin`, `onSessionLeave`
- Users: `onUserJoin`, `onUserLeave`, `onUserVideoStatusChanged`
- Chat: `onChatNewMessageNotify`
- Screen share: `onUserShareStatusChanged`
- Audio: `onUserAudioStatusChanged`
- Errors: `onError`

The chat callback receives a message object, and `msg->getContent()` gives its text:

```cpp
void onChatNewMessageNotify(IZoomVideoSDKChatHelper* helper,
                            IZoomVideoSDKChatMessage* msg) override {
    std::wcout << L"Chat: " << msg->getContent() << std::endl;
}
```

Callbacks you have no use for still have to be implemented, with empty bodies.